**Q: My streaming loop checks `event.type === "content_block_delta"` and then `event.delta.type === "text_delta"` just to print words. Is there something shorter in the Anthropic TypeScript SDK?**

Yes: `stream.on("text", ...)`. The `text` event provides just the delta string, meaning the newly generated piece of text, so you no longer need to filter `content_block_delta` events for `text_delta` by hand.

```typescript
import Anthropic from "@anthropic-ai/sdk";

const client = new Anthropic();

const stream = client.messages.stream({
  model: "claude-opus-5-6",
  max_tokens: 64000,
  messages: [{ role: "user", content: "Write a story" }],
});

stream.on("text", (delta) => process.stdout.write(delta));

await stream.finalMessage();
```

Iterating over the Claude API events yourself still makes sense when you need other delta types, such as `thinking_delta`.